To narrow a client list by next deadline or health score, or to find out who manages a client and who has access, an accounting firm can ask Claude directly. Filtering by managed status, product or accounting integration is possible too. These abilities make up the Portfolio features of the Dext connector, which reads practice data from the Dext bookkeeping automation platform.